**Q: What does a single calculated value actually look like in the JSON? I'm new to the Allotrope Simple Model and a concrete example would help.**

The field classification guide of the instrument-data-to-allotrope skill, in the Bio-Research plugin of anthropics/knowledge-work-plugins, shows this calculated data document for the Allotrope Simple Model (ASM):

```json
{
  "calculated-data-name": "viability",
  "calculated-result": {"value": 95.2, "unit": "%"},
  "calculation-description": "viable cells / total cells * 100"
}
```

Three fields make up the example. `calculated-data-name` labels the quantity, here "viability". `calculated-result` is an object that holds a `value` and a `unit`, so the number 95.2 travels with "%". `calculation-description` states the formula in words, in this case "viable cells / total cells * 100".